The September journal entries added in Claude Academy's ASC 606 accounting tutorial divided revenue 80% to Platform, 12% to Support and 8% to Services. Those percentages came from an analysis of the existing entries for July and August. Detecting an established pattern in a spreadsheet and following it for new rows is a capability of Claude in Excel.